After a day of showroom calls, Magda, who sells kitchen renovations, has a list of record changes to make in GoHighLevel. One customer signed, another backed out, a third raised the budget, and a walk-in needs a new entry. She wants help with the edits but also wants to check each one.

The `update-deals` skill in the Sales Pipeline for GoHighLevel plugin, a MakeBox plugin for Claude, handles all four. It moves GoHighLevel deals to another stage, changes a deal's value, owner or close date, marks deals won or lost, and adds new deals. Each of these happens only after approval, and the plugin's listing says the user approves the exact change. Magda would ask Claude to mark the first deal won, mark the second lost, update the third's value and add the fourth, approving each one.